# Help-desk reference: Claude Code plugin policy messages

Developers on machines governed by Claude Code managed settings (the policy that an administrator delivers to the whole organization) report a few recurring messages. Each points to a specific setting.

**`is blocked by enterprise policy`.** The developer tried to add a marketplace, a catalog of plugins, from a source outside the `strictKnownMarketplaces` allowlist. A typical trigger is `/plugin marketplace add https://example.com/other-marketplace.git`. The sources that are allowed follow this phrase in the message.

**An exit message naming `disableSideloadFlags`.** The policy contains `"disableSideloadFlags": true`, and the developer ran something like `claude --plugin-dir ./x`. That setting blocks the `--plugin-dir` flag.

**`Auto-update for '<name>' is set by`.** An error that begins this way answers an attempt to flip auto-update in `/plugin`. Plugin auto-update is a background job that runs after startup for marketplaces that have it on, and administrators can govern it per marketplace, fleet-wide, or per user group through release channels. Here the managed `extraKnownMarketplaces` entry for that marketplace sets `"autoUpdate"` to `true` or `false`, so Claude Code refuses the toggle. Had the managed entry left the field unset, the developer's choice would persist.

**A skill from your marketplace shown as ignored in `/status`.** This relates to `allowManagedPermissionRulesOnly` and the exemption that qualifying marketplaces get for the `allowed-tools` frontmatter field. Check that the marketplace's entry meets the conditions for its type. For a `github` entry in `strictKnownMarketplaces`, compare its `path` field with the path used when the marketplace was added: the two should match, or neither should have one.